`stop_reason: requires_action` on an `idle` Claude Managed Agents (beta) session ordinarily means a call is waiting on the client. On a self-hosted environment it can signal something else: the worker failed the work item it claimed, for example because of a memory-store mount error, and no error event was emitted. The fix is to send `user.interrupt`, which re-queues the work for the next worker claim.